The tear-sheet skill in the partner-built S&P Global plugin (Anthropic's anthropics/financial-services repository) prefers tool-returned fields to manual computation. Under Data Integrity Rule 5, if the S&P Global tools return a pre-computed field such as net debt, EBITDA or FCF (free cash flow), Claude uses it directly and computes manually only when the field isn't returned, which reduces discrepancies. Rule 6 covers multiple tear sheets for the same company: Claude reuses the same retrieved values so net debt, revenue, EBITDA, margins and growth rates match exactly.